The system prompt of an energy-metering assistant opens by telling the agent to run `go env -w GOPRIVATE=go.example.com`. Its developer also listed a Go tool from that host among the preinstalled software and expects the command to make that install work.

The order of events rules this out. In a `limited` Claude Managed Agents (beta) environment, Go modules in `packages` install before the agent can set `GOPRIVATE` or `GONOSUMDB`, so neither setting helps them.

Modules from hosts outside Anthropic's well-known public list should be installed during the session instead. The developer removes the tool from `packages` and adds `go.example.com`, plus any host storing its code, to `allowed_hosts`. In each session the agent sets `GOPRIVATE` and then fetches the tool. Both settings skip verification against `sum.golang.org`, so they are for trusted hosts only.